A studio runs a Claude agent that repairs broken builds in its mobile-game repository. The lead wants to put a savings figure in next quarter's budget, based on deleting the fussy workflow rules at the top of the prompt.

A measured case argues against budgeting that figure early. An agent's dated opener forced plan files, a re-read after every edit and a full test suite after every change. In audit it looked like an obvious cost win, and the point prediction for the cleaned version was a cut of about 32%. The cleaned opener saved nothing. Both cleanup cells, the tested configurations, landed above the ceilings of the 80% cost intervals registered before the runs. Per-run cost was bound by turn count and context growth. The lead should run the cleaned prompt on the studio's eval, on a frozen model, before promising any number.